**Risk posture and severance examples in `customize`**

The `customize` skill of Anthropic's employment-legal plugin (anthropics/claude-for-legal) gives sample explanations for profile edits. For moving risk posture from middle to conservative, the sample reads: "I'll flag more terminations for escalation, recommend more protective release language, and be stricter on restrictive covenants." For changing the severance framework from 2 weeks per year to 4 weeks per year, the sample says `/termination-review` will use the new baseline in severance calculations.